A laptop went missing at a trade show, and on it was a config file holding the Claude credential for a kitchen-design app's demo. The on-call developer wants that credential switched off and labeled, so teammates see why it stopped working.

The Admin API does both through one update call on the key. In the Python SDK, `status="inactive"` deactivates it and `name` gives it a new name:

```python
client.beta.organization.api_keys.update("apikey_...", status="inactive", name="New Key Name")
```

The first argument is the key's ID, which begins with `apikey_`. The developer replaces `"New Key Name"` with a label such as the date of the loss. Since the same method handles deactivation and renaming, and accepts both at once, no second request is needed. The client reads an Admin API key (`sk-ant-admin...`) from `ANTHROPIC_API_KEY`.